**We've used our own cease-and-desist template for years and the partners are attached to it. Will the ip-legal plugin's cease-desist skill just ignore it and write in its own format?**

No. The cease-desist skill in the ip-legal plugin, part of Anthropic's claude-for-legal repository, instructs Claude to read any cease-and-desist template or enforcement playbook that is referenced in the seed documents of your practice profile, and then to match that document's structure. The practice profile is the plugin's `CLAUDE.md` configuration file. The instruction covers templates and playbooks referenced there, so yours needs to appear among those seed documents for the skill to pick it up.